By the fiftieth listing, a property-comparison agent's conversation with Claude is mostly old lookup results. The Java developer has been deleting them from the message list with a hand-written loop and wants the platform to clear them once the input reaches a certain size.

Context editing on Claude Platform does this job. It is beta in the Anthropic Java SDK, so it goes through `client.beta().messages()`. The request passes a `BetaContextManagementConfig` to `.contextManagement(...)`.

```java
.contextManagement(BetaContextManagementConfig.builder()...)
```

The config holds an edit strategy. `BetaClearToolUses20250919Edit` suits the tool lookups here, and `BetaClearThinking20251015Edit` is the other strategy. The input-token trigger is a separate object: the developer builds a `BetaInputTokensTrigger` first and hands it to the edit's builder. A shortcut such as `.inputTokensTrigger(N)` does not exist on the edit builder. Running `javap` on the edit and trigger classes shows the exact setter names.